# Worked example: looking at lab data with Claude before writing a report

A student has measurements from a lab session and opens a chat in the Claude desktop app. Inline visuals, the charts, diagrams and tools that Claude draws within its answers, work there and on claude.ai on the web, on all plans while in beta. They are not on mobile yet.

**Bringing the material.** The student uploads the file and writes, "Here's my data. Help me see what's in it before I write anything up." Claude builds a chart around those measurements. It can do so because an inline visual is made from what the user has provided: uploaded files, the context of the conversation, or what Claude knows about the user. Lecture notes or a hard problem could be handled the same way, producing a map of connected ideas, a quiz or a correction.

**Adjusting.** Some labels are cut off, so the student asks Claude to fix the formatting. The student then says the chart is missing a layer that separates the trials, and Claude redraws it.

**Going deeper.** Clicking a button at the bottom of the chart sends a follow-up. A second visual appears below the first, which stays in place, and the student scrolls between them.

**Checking.** The chart was built for this question and did not come from a verified source, so it can contain errors that a textbook figure usually would not. The student reads it skeptically and checks it against a real source before relying on it.

**Saving.** Hovering over the chart reveals options in the corner. The student picks "Copy as image" for a snapshot in the notes. "Download as SVG" and "Download as HTML" provide the source code instead.